**Extension repository in MCP**

An extension repository is a repository in the official `modelcontextprotocol` GitHub organization whose name carries the `ext-` prefix, such as `ext-auth` or `ext-apps`. SEP-2133 (created 2025-01-21) described its purpose as grouping Model Context Protocol (MCP) extensions in a specific area, for example auth, transport or financial services. The core maintainers decide when to create one. SEP-2133 is Final and historical, and the current MCP specification is authoritative.